Finding out who at a firm knows a key prospect, spotting accounts that are at risk, bringing up cross-sell signals and producing meeting briefs are four jobs that one Claude marketplace plugin says Claude can handle as part of a team's everyday workflow. The claim comes from Introhive's listing for the Introhive MCP Server, which is built for professional services firms and connects Claude to a firm's collective relationship network.